**The advisor's `model` field when Claude Fable 5.2 is the executor**

In the advisor tool, a beta feature of Claude Platform, the advisor's `model` names the model that advises the executor, which is the model handling the request. With a Claude Fable 5.2 executor, exactly two values are accepted:

```text
claude-fable-5-2
claude-mythos-5-2
```

Anything else produces a 400 error. That includes Claude Fable 5 and Claude Opus 5.5, both valid advisors for a Claude Fable 5 executor. Treat the two model names as one change: edit the advisor's `model` at the same moment you edit the executor's.